Each hackathon run by a coding-bootcamp operator gets its own workspace on Claude Platform on AWS. When an event ends, the developer looks for a way to erase the workspace and finds no delete route. She also wants mentors' roles unable to retire or edit workspaces.

Workspaces support archive only, with no hard delete. The cleanup job calls `POST /v1/organizations/workspaces/{id}/archive`, which the `ArchiveWorkspace` IAM action authorizes.

That detail shapes the mentors' policy too. A deny on `aws-external-anthropic:Delete*` does not block `ArchiveWorkspace`, so a mentor whose role otherwise allows the action could still archive a live event's workspace. To shut every write route under `/v1/organizations/workspaces`, the policy denies all three write actions:

```text
aws-external-anthropic:CreateWorkspace
aws-external-anthropic:UpdateWorkspace
aws-external-anthropic:ArchiveWorkspace
```